**When the menu doesn't offer the layout you want**

A game developer named Ines wants to spell out exactly how Claude Code prints the time. She opens `/config`, looks at **Time format**, and finds only a short list of fixed choices.

That list holds only the presets: `"auto"`, `"12-hour"`, `"24-hour"` and `"24-hour-utc"`. The underlying `timeFormat` setting (Claude Code v2.1.257 or later) also takes a strftime pattern, a format string built from `%` directives, but a pattern has to be written into a settings file such as `~/.claude/settings.json`:

```json
{
  "timeFormat": "%H:%M"
}
```

Claude Code then shows times like `18:05`. The rule for recognizing a pattern is simple: any value with a `%` in it is treated as one. Any other value that isn't a preset counts as `"auto"`, so if Ines typed `"HH:MM"`, she would get the built-in format.